**`isError` and `ProtocolError`: two ways `callTool` reports failure**

`isError` and `ProtocolError` mark two kinds of failed tool call in the Model Context Protocol (MCP) TypeScript client. `isError` is a flag set on the result that `callTool` returns when the tool itself fails. `ProtocolError` is what `callTool` throws when the server rejects the call or when the result does not match the tool's output schema. The "Build an MCP client" tutorial (MCP docs, 2026-07-28) sends either kind back to Claude as a failed tool result, which gives Claude the chance to correct itself and try again.